**Q: I keep seeing "connectors" and "skills" mentioned for Claude for Financial Advisors. Am I right that one gets the data and the other does something with it?**

Yes, that is the division. Anthropic's Claude for Financial Advisors has two components. Connectors let Claude access the custodians, asset managers and wealth technology providers that advisors rely on most, so an advisor can work with a client's information in one place. Skills then use that information to help with specific tasks, such as meeting prep, portfolio analysis and compliance checks. Anthropic states that the skills always operate in service of the advisor's own judgment and style.